It is six in the evening, and Tomás has a half-built checkout screen for his mobile shop app. He started the Claude Code session with `claude --worktree checkout-ui`, and he worries that quitting will throw away the unfinished edits.

Claude Code does not decide that for him. His session lives in a git worktree, a separate working directory with its own branch, which Claude created with git. Because the worktree has work in it (changed or untracked files, uncommitted submodule work, or new commits), Claude prompts him to keep or remove it when he exits the interactive session. Choosing keep preserves the directory and the branch, so he can return tomorrow. Choosing remove deletes the worktree directory and its branch along with all the work in them, commits included. Tomás picks keep.